**How many tools does the ZoomInfo connector for Claude have, and which handle contact and company search and enrichment?**

The ZoomInfo connector in the Claude marketplace lists 21 tools. Five of them are the search and enrichment tools for contacts and companies:

- `search_contacts`
- `enrich_contact`
- `search_companies`
- `enrich_company`
- `enrich_company_signals`

Enrichment here means adding ZoomInfo's data points to a contact or company. The two search tools use plural nouns (`search_contacts`, `search_companies`), while `enrich_contact` and `enrich_company` use the singular. Contacts have one search tool and one enrichment tool in this group, and companies have one search tool and two enrichment tools, the extra one being `enrich_company_signals`.